**Paused turns among successful Claude batch results**

Some results marked `succeeded` in an ended Message Batch may be turns that paused and still need resuming. Each such turn has a resumption token, which can expire not long after the batch has ended, so an application should look for pauses and resume them without delay. This situation arises in the Message Batches API when the requests use Resumable Messages.